Whether a user must approve a local MCP server's launch settings in Claude Desktop on 3P depends on where the values come from. An MDM profile, the local configuration file and the Enterprise Admin Console can set them without approval. Values returned by a bootstrap server wait for the user's approval, except when machine-scoped device management set the bootstrap server's address, and `trustBootstrapDelivery` overrides this default. On a `stdio` entry in `managedMcpServers`, the rule covers fields such as `command`, `args`, `env` and `envHelper`.